**Comparison: Claude Platform on AWS and Claude on Amazon Bedrock**

Anthropic offers two Claude API options on Amazon Web Services (AWS). Its Claude on AWS page describes each one with different emphases, summarized here.

| Topic | Claude Platform on AWS | Claude on Amazon Bedrock |
|---|---|---|
| Short description | "Access the complete Claude Platform on AWS." | "Frontier models inside the AWS security boundary." |
| What the customer gets | The native Claude experience and the full suite of Claude models and capabilities | Claude called through the Bedrock SDK and integrated into the team's AWS workflows |
| Access and oversight | AWS-native authentication, with native AWS integration for IAM and auditing | Unified governance, in which the customer applies its own policies, logging, and access controls |

IAM is AWS Identity and Access Management, the service that controls who may use AWS resources. An SDK is a software development kit, a library for calling a service from code.

On billing, Anthropic says that Claude Platform on AWS has AWS-native billing and dual commitment retirement. Usage is billed by AWS on one AWS invoice, and it counts against the customer's AWS commitment.

On where data is processed, Anthropic says that with Claude on Amazon Bedrock the inputs, the outputs, and inference (the running of the model to produce a response) all take place inside the AWS security boundary that the customer controls. That arrangement supports international data locality.